# Comparing boundaries: what still runs and what stopped in Claude Desktop

The November 2026 releases tightened some limits and loosened others. The table sorts five changes by direction.

| Area | Release and scope | Direction | Behavior |
|---|---|---|---|
| Terminal panel | v4.23118.0 (2026-11-05), third-party deployments, local Code sessions on macOS and Linux | Tighter | Claude reads tabs but no longer opens or types in them. |
| Subfolder skills | v4.23118.1 (2026-11-09), Code | Tighter | Skills in a subfolder's `.claude/skills` do not load during a session with Claude Code's sandbox on. |
| Review status | v4.23118.0, third-party deployments | Tighter | `disableNonessentialServices` also stops the Code tab from reading GitLab merge request and Gerrit change status. |
| HTML previews | v4.23118.0, third-party deployments, SSH and WSL sessions | Looser | The page's inline scripts run. |
| Calls from a mod | v4.23118.1, third-party deployments | Mixed | No approval card is ever shown. |

Each row has conditions. The Terminal limit holds where the organization's configuration sets `allowedWorkspaceFolders`, or leaves `coworkEgressAllowedHosts` unset or without `*`, and your own use of the panel is untouched. Subfolder skills work if the session starts in that subfolder. GitHub status is not affected by the `disableNonessentialServices` change.

Inline scripts stay off when Claude Code's managed settings set `disableBrowserExternalNavigation`, which also confines the Browser pane to localhost. A new settings file needs `parentSettingsBehavior: "merge"` to keep Desktop's policy.

A mod is a plugin's own code. Its tool calls run wherever only the user's approval or Auto mode would have stopped them, connector tools without a `toolPolicy` entry included, and they are refused for tools set to `ask`.